**Handing a repeated browser routine to Claude**

A browser chore that goes the same way every time can be taught to Claude by doing it once while the extension records. The user starts with the record icon in the extension panel, carries out the routine, ends the recording, and stores the result as a shortcut to use later. Claude then knows how to repeat those actions. This capability is workflow recording in Claude in Chrome, and the classic side panel is the only place that offers it; the Cowork side panel does not.